**Retiring, reading or editing one federation rule from TypeScript**

A developer who wants to retire an organization's federation rule will find no delete call for it in the Anthropic TypeScript SDK. The available operation is archiving, a POST to the rule's path with /archive appended, exposed as `client.organization.federation.rules.archive`. Fetching the rule by its ID is a GET handled by `retrieve`, and editing it is a POST handled by `update`, the only one of these calls that also takes a params object. Whichever is used, the result is typed `FederationRule`.

```
// POST /v1/organizations/federation_rules/{federation_rule_id}/archive
client.organization.federation.rules.archive(federationRuleID)

// GET /v1/organizations/federation_rules/{federation_rule_id}
client.organization.federation.rules.retrieve(federationRuleID)

// POST /v1/organizations/federation_rules/{federation_rule_id}
client.organization.federation.rules.update(federationRuleID, { ...params })
```